**Update Slack Channel (Claude API, beta)**

Update Slack Channel is a beta endpoint of the Claude API that belongs to the organization-level Claude Tag routes. It is called with the POST method, and its job is to change the Claude Tag settings that one Slack channel stores. The `{id}` segment of the path names the channel being changed.

```
POST /v1/organizations/claude_tag/slack_channels/{id}
```

Group direct messages are an exception: they take no settings, and the call returns 400 for them.